A developer at a law firm is checking the small script that sorts and filters a generated table of vendor names and links. The values came from outside parties, and he wants a checklist for what the script and the links may do with them.

The dashboard template in Anthropic's claude-for-legal repository gives three rules beyond HTML-escaping untrusted values:

1. In the inline JS sorter/filter, set cell text via `textContent`, never `innerHTML`.
2. Do not emit `<script>` blocks whose contents interpolate untrusted strings.
3. Do not render untrusted URLs into `href` or `src` without scheme-checking, allowing only `http:`, `https:` or `mailto:`.

Untrusted here means any value that came from outside the session. The template's concern is attacker-controlled cell content executing as browser JavaScript, and it treats a dashboard that a reviewer opens in a browser as a trust boundary.